**One post in Slack instead of forty typed addresses**

Tomás, an admin at a game studio, wants to announce in the company Slack channel that Claude is available and let people join from there. He would rather not collect and enter everyone's email address.

On Claude Team and Enterprise plans, Admins and above can generate a shareable invite link for this purpose, unless the organization uses single sign-on (SSO), where invite links aren't available. Tomás finds and copies the link in Organization settings > Organization and access, then posts it in Slack, an email thread or the team wiki. On a non-SSO Enterprise plan, an admin first has to enable links on that page.

If the link travels further than he intended, he has two remedies. Disabling it, which admins can do at any time, immediately invalidates all existing links. Regenerating it invalidates the previous link.